**`workflow_run.status_running` and `workflow_run.status_idle`**

`workflow_run.status_running` is emitted when a workflow run starts to execute and again each time it resumes after being idle. `workflow_run.status_idle` is emitted each time the run goes idle, whatever the cause. Both belong to the Managed Agents (beta) session stream in the Claude API, where a workflow run is background work started by the session's agent. A run that starts idle emits `workflow_run.status_idle` first. If a run ends while idle, no `workflow_run.status_running` comes between that idle event and `workflow_run.status_ended`.